# Comparing the Three Role Scopes in Zoom Classic OAuth

Zoom's classic OAuth scopes are named permissions, grouped by category and tied to lists of APIs. The Role category, as recorded in the reference that ships with the oauth skill of the Zoom plugin for Claude (anthropics/knowledge-work-plugins), holds three scopes.

| Scope | Description |
|---|---|
| `role:master` | View and manage sub account user roles |
| `role:read:admin` | View all user roles |
| `role:write:admin` | View and manage all user roles |

The next table shows which APIs are associated with each one.

| API | `role:read:admin` | `role:write:admin` | `role:master` |
|---|---|---|---|
| List roles | yes | yes | yes |
| List members in a role | yes | yes | yes |
| Get role information | yes | yes | yes |
| Create a role | no | yes | yes |
| Update role information | no | yes | yes |
| Delete a role | no | yes | yes |
| Assign a role | no | yes | yes |
| Unassign a role | no | yes | yes |

Two patterns stand out. The scope `role:read:admin` stops at three read APIs, which list the roles, list a role's members and get a role's information. None of them creates, changes or assigns anything.

The columns for `role:write:admin` and `role:master` are identical, with eight APIs each. What separates these two scopes is whose roles they concern. The description of `role:master` names sub account user roles, whereas `role:write:admin` is described in terms of all user roles. Both lists also contain the three read APIs found under `role:read:admin`.